A backend developer is cleaning up old revisions of a Claude skill. She copied the argument order from her working `client.skills.versions.list(skill_id)` call, wrote `client.skills.versions.delete(skill_id, version)`, and Python rejected it.

In the Anthropic Python SDK, the two methods that address a single skill version have the signature `(version, *, skill_id)`. The version comes first, and the `*` makes `skill_id` a required keyword-only argument, so it must be passed by name.

```python
found = client.skills.versions.retrieve(version, skill_id=skill_id)
gone = client.skills.versions.delete(version, skill_id=skill_id)
```

The `retrieve` method calls `GET /v1/skills/{skill_id}/versions/{version}` and returns a `SkillVersion`. The `delete` method sends DELETE to that same path and returns a `DeletedSkillVersion`. The URL puts the skill ID before the version, which is the reverse of the Python argument order. In both lines `client` is the SDK's client object.